`quickstart-copilot-kit-financial-assistant-env` is the environment name that can cause a conflict in the copilot-kit-ag-ui finance assistant quickstart in anthropics/claude-quickstarts. When an environment with this name already exists in the workspace, `ant apply` returns a 409 on the environment. The fix is to change the `name` value in `environments/financial-assistant.yaml`.